**Reviewing a PR that handles schema-based responses from Claude Sonnet 5.6. What should I check for?**

For structured outputs or strict tool use on Claude Sonnet 5.6, look for these four things:

* The project is on the latest version of its SDK.
* The stop reason is examined before anything else. A JSON output is used only at `end_turn`, and tool calls run only at `tool_use`.
* JSON comes from the last `text` block, since an earlier one can contain unfinished JSON.
* Values are looked up by key. Fields might arrive in an order different from the schema's, so positional reading is unsafe.